The **Full content** setting on a Claude OpenTelemetry destination is no guarantee that prompts and responses will appear in the spans. A destination is the OTLP endpoint to which the Claude API exports spans. If it is set to **Full content** and the spans still arrive without that text, check whether your organization has a data-handling restriction with Anthropic under HIPAA or FERPA, since either one might be the reason.